**Q: I'm new to the Anthropic Python SDK. What types do requests and responses use, and can VS Code flag my mistakes before I run anything?**

Nested request parameters in the Anthropic Python SDK are TypedDicts, which are Python dictionaries with declared keys and value types. Responses come back as Pydantic models. Because both sides are typed, your editor can offer auto-complete and show documentation while you write calls such as `client.messages.create(...)`.

To have VS Code show type errors as well, change the setting `python.analysis.typeCheckingMode` to `basic`. That helps you catch bugs earlier, while you are still editing. The Pydantic response models also carry helper methods for tasks such as serializing back into JSON.